# Choosing Where Claude Science Runs Your Code

Claude Science in Claude runs code in the cloud unless you choose otherwise. The alternatives are your own computer, server, lab machine, or cluster. The closed Claude Science desktop app worked differently: it ran code on your computer or a Linux server, plus remote compute you connected. This guide matches common situations to a choice.

**You work through an analysis without long pauses.** The cloud default fits. Your data stays loaded between steps, which is how Claude replaces the old app's persistent kernels.

**You load a dataset and return to the chat hours later.** Choose your own computer or cluster. In the cloud, loaded data may be cleared when a chat is idle, and your own computer or cluster keeps it loaded longer.

**You had a lab server or cluster set up as an SSH host in the old app.** Connect it again in Claude, one server or cluster at a time. The two methods differ in sandboxing:

| Method | Notes | Sandbox |
| - | - | - |
| Remote control | Recommended | Code runs in a sandbox by default |
| SSH from the Claude desktop app | Uses your existing key | Shell commands run without a sandbox |

Pick remote control if you want code sandboxed by default. If you pick SSH in order to reuse your key, remember that shell commands are not sandboxed.

**You used Modal from the old app.** That connection is not carried into Claude. Use the new Modal plugin in the Claude Directory, at claude.ai/directory/modal. You keep your Modal account, images, and data.